Long-form content, large structured data and big code generation jobs can need a very long output in a single turn. On March 30, 2026, Anthropic lifted the ceiling on `max_tokens` to 300k for this kind of work. The higher cap was announced for the Message Batches API with Claude Opus 4.6 or Claude Sonnet 4.6 as the model. To turn it on, a developer includes the beta header `output-300k-2026-03-24`.